**Can my Claude Code mod alert me outside the Claude Code window, and can I make it use a particular channel such as kitty?**

Yes to the alert, no to picking the channel. `$.ui.notify(text)` sends a notification from the user's terminal, outside Claude Code, in the way that the user's `preferredNotifChannel` setting says. The mod can't choose the channel.

The title is the mod's name unless you pass a non-empty `{ title }`, which is shown as you give it.

```javascript
$.ui.notify('Build finished')
```

Claude Code also doesn't limit how often a mod notifies, so a call inside a frequent timer isn't throttled for you. The user's setting is the only switch.